Luca has half-finished feature work spread across his checkout when an urgent bug report arrives. His usual workaround is to clone the repository into a second folder and start over there.

Claude Code's `EnterWorktree` tool handles this. It creates an isolated git worktree, a separate working copy of the same repository, and switches into it, so Claude can fix the bug away from Luca's unfinished changes. The tool can also switch into a worktree that already exists. If Luca set one up last week for a hotfix branch, Claude can move into that one rather than creating another. When the fix is finished, the companion `ExitWorktree` tool leaves the worktree session, keeps or removes the worktree, and returns to the original directory.